A travel company runs an itinerary assistant whose sessions stretch over many exchanges. The developer notices something odd: when the agent asks a second model for a sanity check near the start, the check uses few tokens, but the same kind of check near the end uses many more.

This pattern is expected in Claude Managed Agents (beta). The second model is the advisor, which the session's primary thread consults for strategic guidance. Every consultation sends it the primary thread's conversation up to that point. A longer conversation makes a larger input, so late consultations consume more input tokens than early ones.

The platform composes that input, so the agent doesn't write it. To track the growth, the developer can compare the usage on each advisor thread. The system prompt can also say when to consult, for example before major planning decisions, which helps because consultations are billed at the advisor model's rates.